**API keys and sensitive actions: the January 7, 2027 default**

API keys got a narrower default on Claude Platform on January 7, 2027. From that date, a key could no longer perform sensitive actions in a Claude Console organization by default. Inviting members was one example of a sensitive action covered by the change. The block was announced as a default, under the title "Sensitive actions blocked for API keys by default."